**Keeping a second supplier possible**

Whether a plant can later bring in a second source for a part is decided by who ends up owning the tooling. For that reason a quote request should make suppliers declare ownership in their bids, a point that carries the same weight as price. This guidance appears in `bid-comparability.md`, the reference on comparable bids in the supplier-quote-request skill of the Claude for Manufacturing plugin.